Three people at a ski resort fetch the agent's daily grooming plans three ways: a TypeScript service, a raw HTTP script and a terminal. The service's author assumed that calling `client.beta.files` would send every header needed for listing one session's files.

It does not. Filtering the Files API list by `scope_id`, the parameter that selects one Claude Managed Agents (beta) session, requires the `managed-agents-2026-04-01` header, and `client.beta.files` does not add it. Each route supplies it explicitly.

In the SDK (`@anthropic-ai/sdk` 0.88.0 or later, Python `anthropic` 0.92.0 or later), pass `betas`:

```ts
client.beta.files.list({
  scope_id: session.id,
  betas: ["managed-agents-2026-04-01"],
})
```

On raw HTTP, send `anthropic-beta: managed-agents-2026-04-01`. With the `ant` CLI, run:

```
ant beta:files list --scope-id <session_id> --beta managed-agents-2026-04-01
```